**How a server paces event polling**

An MCP server that offers events by poll can adjust how often clients poll while it runs, without being tied to one fixed frequency. Clients SHOULD follow the pacing the server sets, and an enterprise deployment may layer further rate limits on top. The value that carries this pacing is `nextPollMs`, defined by the Model Context Protocol's Events extension in SEP-3415, a proposal created on 2026-10-05.